A lab manager with a spreadsheet of designed proteins wonders what to type so that Claude checks them properly before anyone spends money on DNA. With the binder-gauntlet skill from Anthropic's anthropics/life-sciences repository installed, ordinary requests match what it is meant for. The skill's description says to use it when a user says "validate these binder designs", "run the gauntlet on these", "check developability" or "sequence liabilities". It also covers a user asking which designs should go to the lab, or asking for controls, a specificity panel or a validation dossier for designed binders. The manager could therefore write "which of these designs should go to the lab?" and fall within the cases the skill lists. Binder-gauntlet validates and profiles de novo designed protein binders and miniproteins against any protein target.